**When reusing a container stops being optional**

Each Claude API request that uses code execution gets a new container unless the client reuses an existing one, and reuse is normally a way to keep state. That choice disappears once Claude's code has called one of your tools and is waiting for the answer. A request delivering that answer without naming the paused container is rejected. To avoid the rejection, read the ID from the paused response and send it as `container`, as in the Python argument `container="container_xyz789"` to `client.messages.create`. The rule is part of programmatic tool calling, available with code execution tool version `code_execution_20260120` or later.